The `fallbacks` array on a Claude API beta `/v1/messages` request is an ordered chain of substitute models, used when the requested model declines for policy reasons. Its entries are tried in the order in which they are written. If the model in the first entry also declines, the second entry is tried, and so on down the array. The model values below are placeholders.

```json
{
  "fallbacks": [
    {"model": "<tried first>"},
    {"model": "<tried if the first also declines>"}
  ]
}
```